**Q: I built a Claude plugin and want anyone to be able to find it. How do I get it listed?**

You list it in Anthropic's directory by submitting it from a GitHub repository through the developer portal at claude.ai/directory/manage. Submitting doesn't publish it immediately, because Anthropic checks each version of the plugin before that version can go live. After the plugin is listed, people can add it from claude.ai and use it in three places: chat, Cowork, and Claude Code. This route assumes the plugin already lives in a GitHub repository and that you want a public listing. If you only want teammates or your own organization to have it, you can share it without a public listing instead.